**I heard Satispay's engineers write about three-quarters of their code with Claude. Is that figure right?**

Yes. Anthropic's case study on Satispay, the Italian payment network, reports that more than 75% of the code committed to Satispay's repositories each month was generated with Claude. The measure is monthly committed code across the organization, and the case study uses it as its headline. Adoption was broad too: over 90% of Satispay's engineers used Claude Code, Anthropic's coding tool, which the case study says runs on every engineering laptop at the company.